**I'd like Claude Code to know about my project from one session to the next, and I want more say over how it behaves. Does Anthropic's webinar series get into that?**

Yes, both are listed topics in Anthropic's Claude Code webinar series. The first is building a persistent, project-aware setup, which the series teaches using three things: CLAUDE.md, smart prompting and structured workflows. The second is controlling Claude's behavior, which it teaches with CLAUDE.md and Hooks. CLAUDE.md therefore appears in both topics: it is paired with prompting and workflows for the project setup, and with Hooks for behavior control.